Lucía's team uses a Claude Code plugin that has a `command` source, which Claude Code runs as a local command in the background. On one teammate's machine those background runs never happen. He points out that the only unusual thing in his setup is a network setting, and this command is local.

That setting is the cause. `CLAUDE_CODE_DISABLE_NONESSENTIAL_TRAFFIC`, the environment variable that disables auto-updates, telemetry and other nonessential network traffic, also stops the background runs of plugin `command` sources. They are local commands, not network traffic, but they can trigger dependency installs, which is why the variable covers them. He can confirm the value in his shell:

```bash
echo $CLAUDE_CODE_DISABLE_NONESSENTIAL_TRAFFIC
```

Any non-empty output, including `0` or `false`, means the variable is in effect, and he has to unset it.